A draft report on a city-transit trip planner (Claude Sonnet 5.5, Claude API) opens with "12% of chats lose reasoning." A reviewer asks which chats, on what setup, and how early.

The document being drafted is a break profile for preserved thinking, the check that replayed `thinking` blocks match the conversation that produced them. It begins with its assumptions: scope, traffic classes, platform and model, enforcement status, and quality bar. A baseline of three measures follows. The first is the share of conversations with a break. The second is the first-break turn distribution, reported as median and range. The third is replayed-thinking coverage: how much of the slice, the set of captured conversations under test, actually replayed thinking. The unit is the conversation, because one stale block fails again on every later request and per-request counts overstate the damage.